An ending notice tells the agent in a Claude Managed Agents (beta) session that one of its dynamic workflow runs has ended. The server sends it after `workflow_run.status_ended`, and the agent then takes a turn on it. Clients never see the notice as an event, on the primary stream or any other. Waiting for an `agent.thread_message_received` from the run is therefore the wrong way to detect it.